A mismatch between what an estate plan intends and what an account shows is left for people to evaluate: the advisor and, where appropriate, the household's estate attorney. The brief points out the discrepancy without calling it legally deficient and without proposing a particular remedy. This boundary, stated as "No legal advice or legal conclusions," is one of the out-of-scope items for Claude in the estate-and-tax-brief skill of Anthropic's Claude for Financial Advisors plugin.